**Make a plugin available to one team using Python**

*Hi! Our sales group should get an organization-owned plugin in Claude Enterprise. I've found the group's ID. What does the call look like?*

Use the Plugins API's `installation_settings.update` method in the Anthropic Python SDK. The target, here your group's `rbac_group_` ID, is the positional argument. The plugin and the preference are keywords:

```python
client = anthropic.Anthropic()

setting = client.organization.plugins.installation_settings.update(
    "rbac_group_01F3xQqQzXyWvUtSrQpOnMlK",
    plugin_id="plugin_01Hq3vX8kZcN2mB7pR4tY9wL",
    installation_preference="available",
)

print(f"plugin_id: {setting.plugin_id}")
print(f"installation_preference: {setting.installation_preference}")
```

The call creates the group's setting or changes its existing value, and returns the setting. Besides `available`, the preference can be `required`, `auto_install` or `not_available`. Authenticate with an Enterprise Admin API key that has the `write:plugins` scope.